**I've set the languages and used native scripts. What else improves Claude's multilingual output for, say, holiday marketing messages?**

Two things remain. The first is cultural context: communicating effectively often takes cultural and regional awareness that goes beyond pure translation. For a holiday campaign, tell Claude who the readers are and where they live, for example "Write this for shoppers in Brazil, in Brazilian Portuguese," so that the request covers the audience as well as the words.

The second is Anthropic's general prompt engineering guidance. It applies to multilingual work with Claude too, and following it can further improve output quality. Treat a prompt aimed at Portuguese or Hindi output with the same general techniques you would apply to an English one.